Search boxes fail the customers of an office furniture app. One types, "spare room into a workspace, about $900, and I hate glass desks," and gets zero results. The following week she has to explain her taste again.

The shopping agent in Claude for commerce, an open-source reference blueprint, is made for requests like this. It turns a described need into a shortlist and a recommendation. For goals such as a trip, an event, or a room, it plans a coordinated set of items and fits it to a budget, here a desk, chair, and lamp within $900.

Results appear as UI components rendered in the conversation, covering products, comparisons, plans, order status, and the cart. If the customer asks the agent to remember that she dislikes glass, it applies that in later sessions. The memory holds what a customer asks it to remember.